**Moving from Safety Case files to the Safety Cases API: where did `derived_data_object_keys` go?** *I assumed the API returned everything in the file and more.*

It doesn't. The Safety Cases API (beta, part of the Compliance API) and the Safety Case files that Anthropic can write to your cloud bucket each have fields that the other lacks.

- **Only in the file:** `schema_version`, `transcripts[].object_key` and `derived_data_object_keys`.
- **Only in the API:** `type` and `organization_id`.

Check your handling of `transcripts[].user_profile_id` during the move as well. A file omits that key when no user profile ID exists. The API keeps the key and sets it to `null` in two situations: when there's no user profile ID, and when the message is more than 28 days old.